The on-call engineer for a subtitle-translation tool sees 404s from the Claude Messages API in the logs and can't tell which ones mean that the server lost a conversation and which mean something else.

The tool uses message threads, a beta feature (header `message-threads-2026-08-12`) that keeps a conversation on the server for a short time. When the API can't continue a thread, the continue request returns HTTP 404 with this value:

```
error.details.error_code: "thread_not_found"
```

The error doesn't say why, so an expired thread and an unstored turn arrive with the same code. The status alone is not enough either: a request naming an unknown model also returns a 404, and that is not a thread error. The handler reads `error_code` first and replays the conversation from its own copy, in a new create request, when the code is `thread_not_found`.